**Q: Can Claude send a file from a session to one of our MCP servers in Claude Desktop on 3P? Where could the file end up?**

It can, through `mcpFileUploadsEnabled` ("Allow file uploads to managed MCP servers"), a boolean available since version 19.28495.0. The key lets Claude send a session's files to managed MCP servers that accept uploads, and it covers the `http` entries of `managedMcpServers`, the list of servers an administrator configures.

Destinations are restricted. Files go only to the server's own host, or to a host that `allowedEgressHosts` names with no wildcard, so a wildcard entry there does not qualify a host for uploads. The risk to weigh is that servers can keep the files they receive.